**Which object allows or blocks requests for a Claude Tag Bundle?**

Requests made in sessions that can use a Claude Tag Bundle are let through or refused by network rules attached to that Bundle. Each rule of this kind is a Bundle Domain. A response from the Claude API that carries `"type": "bundle_domain"` describes one, and the object's name in the beta API is `BetaClaudeTagBundleDomain`.